**Setting up my first message thread. Most chats never go async, so could I add the wait tool only when one does?**

Declare it at the start. A message thread in the Claude Messages API is one create request followed by continue requests, and a continue request can't send `tools`. The create request is therefore the only place on a thread to declare the wait tool that async tools use.

Adding it afterward takes a new create request that replays the whole conversation with the wait tool declared. Because that changes `tools`, some models require you to leave out `thinking` blocks in the replay, and the change also invalidates the prompt cache.